**The container came back up without complaint, so the new token works, right?** *I've run Compose for years. This is our Claude Enterprise MCP tunnel, after a connect token leak.*

A running container isn't the test; the log is. After you store the new connect token and recreate the tunnel client, read its output from the deployment directory:

```bash
docker compose up -d --force-recreate --no-deps tunnel-client
docker compose logs tunnel-client
```

Two conditions must both hold. The text `relay authenticated` has to be present, and no line may say `at capacity`. Seeing `relay authenticated` alongside an `at capacity` line is a failure, and so is a log that lacks `relay authenticated`. In either case, look up the cause in the tunnel client errors for MCP tunnels.